Two services at a sports-league company upload fixture lists for Claude, and their logs disagree. For files with no end date, the newer service prints `null`, while the older one receives no such field.

The field is `expires_at`, which Claude Platform's Files API uses to report when a file expires. With `client.files` and no beta header (TypeScript SDK 0.119.0 or later), `expires_at` is `null` for a file with no expiry. Requests that send the old `files-api-2025-04-14` beta header get `expires_at` back only when an expiry is set, which explains the older service's output.

```typescript
const fixtures = await client.files.upload({
  file: await toFile(fs.createReadStream("fixtures.pdf"), undefined, {
    type: "application/pdf",
  }),
});
console.log(fixtures.expires_at); // null
```

Moving the older service to `client.files` without the header gives both services the same shape.